**Losing a customer by resending a minute later**

An app refreshes a customer's tokens at `auth.claude.com`, the server replaces the refresh token, and a minute later the app submits the same old token. In Linked billing, part of the Claude Platform OAuth beta, that one request severs the customer's connection. The answer is `invalid_grant`, every token is revoked, and nothing can bill the customer, now shown as **Unlinked**, before they link again. Had the repeat arrived inside 30 seconds of the replacement, the connection would have stayed in place.